An internal-tools engineer at an architecture firm has connected the firm's AI application to a server full of project documents. Right now the app shows one long flat list, and the architects scroll for minutes to attach three files.

Those documents are Model Context Protocol (MCP) resources, read-only data offered as context, and the application is free to present them as it likes. Several interaction patterns are common:

* Tree or list views, for browsing in familiar folder-like structures
* Search and filter interfaces, for finding one specific resource
* Automatic context inclusion or smart suggestions, based on heuristics or AI selection
* Manual or bulk selection, for including one resource or many

An application can also offer a resource picker with preview capabilities, or integrate with existing file browsers and data explorers. For the architects, the engineer combines a tree view, a filter box and bulk selection.